Halima trains new support agents, and one of them asks whether Claude has any tools for looking things up in the company's customer forum. She knows the forum is a Gainsight Customer Community and wants to give the trainee precise names to write down.

The answer is on the Claude marketplace page for Gainsight (Customer Communities). This plugin is the Gainsight Community MCP, which connects a Gainsight Customer Community to Claude. Three of its 13 tools start with the `search_` prefix:

- `search_analytics`
- `search_discussions`
- `search_unified`

Search is the smallest of the plugin's three tool groups, beside four `admin_` tools and six `analytics_` tools. Halima points out one easy slip: `search_analytics` counts as a search tool because of its prefix, even though the second half of its name matches the analytics group.